`Get` is the Go SDK's method name for the organization info call of the Claude Admin API, the API that manages an Anthropic organization. It sits directly on `client.Beta.Organization`, takes a context, and corresponds to the REST endpoint `GET /v1/organizations/me`:

```go
client.Beta.Organization.Get(ctx)
```

The Python SDK spells the same operation `client.beta.organization.retrieve()`, so the Go name is not simply the Python name capitalized.